**I want a shell script to ask my Claude Managed Agents session a question and capture the answer, with nobody at the keyboard. Which `ant` commands fit?**

Use the pair of event commands in the `ant` CLI. `ant beta:sessions:events send` sends your message to the session, and `ant beta:sessions:events list` lets you read the reply afterwards.

The chat command, `ant beta:sessions connect`, is the wrong tool for this job because it needs an interactive terminal. If the session lives on a self-hosted Claude Managed Agents server, make sure `ANTHROPIC_BASE_URL` and `ANTHROPIC_API_KEY` are set for both commands, since `ant` calls the hosted service without them.